**After I run the tool Claude asked for, what exactly goes into the next Claude API request? Just the result?**

More than the result. The follow-up request contains the original messages, the assistant's response, and a user message holding the `tool_result` blocks. It belongs to the canonical loop for client-executed tools, a `while` loop keyed on `stop_reason`:

1. Send a request with your `tools` array and the user message.
2. Claude responds with `stop_reason: "tool_use"` and one or more `tool_use` blocks.
3. Run each tool and format the outputs as `tool_result` blocks.
4. Send the follow-up request described above.
5. Go back to step 2 while `stop_reason == "tool_use"`.

A single response can hold several `tool_use` blocks, so step 3 has to cover all of them.